A worksheet handed to students should not carry commentary meant for the teacher. When Claude adapts a math lesson into tiers with Anthropic's `k12-lesson-differentiation` skill (repository anthropics/k12-teacher-skills), the rule for student pages reads "No teacher notes, look-fors, or rationale." It covers three documents, one for each tier, and the skill's math reference file identifies them by these ids:

```
worksheet_group_a
worksheet_group_b
worksheet_group_c
```